Whether Anthropic's small, specialized review team can see misuse findings is sometimes your choice. The condition is a workspace on Claude Platform (the Claude API, set up in the Claude Console) that uses storage Anthropic runs, with the control displayed in the Console. Select **My organization** to disable Anthropic Human Review, or **Anthropic** to enable it, and allow up to 2 hours for the change. The control is labeled **Who reviews flagged cases?**